**Deleting a single Claude Tag session**

The Compliance API, on the Enterprise plan where it is enabled, can delete one Claude Tag session with its transcript. The endpoint is in beta, needs a Compliance Access Key with the `delete:compliance_user_data` scope, and deletion can't be undone:

```bash
curl --request DELETE "https://api.anthropic.com/v1/compliance/apps/sessions/remote/cse_01SdWvXyZaBcDeFgHjKmNp9Q" \
  --header "anthropic-version: 2026-10-21" \
  --header "x-api-key: $ANTHROPIC_COMPLIANCE_ACCESS_KEY"
```

Neither Slack nor the Claude admin settings has a control for deleting one thread's transcript alone. Requests that the available controls don't cover go to the account team or privacy@anthropic.com.